**Decision guide: who runs a custom tool in a Claude Managed Agents session?**

A custom tool is one you declare on the agent with `"type": "custom"` and execute in your own code. When the agent invokes it, the session's event stream shows an `agent.custom_tool_use` event. The tool's name is in `event.name`, its arguments are in `event.input`, and `evaluated_permission` settles whether the client should run it. In Python there are two ways to take it from there.

**Handle it in your own loop.** You read the event from `client.beta.sessions.events.stream`, check `evaluated_permission`, call the tool, and send a `user.custom_tool_result` back. Reconnecting is also your job.

**Use the session tool runner.** The SDK's `client.beta.sessions.events.tool_runner` executes the custom tool calls that are allowed, posts their results to the session, and reconnects. Choose it when you want execution and result delivery done for you.

The runner does not replace your event loop. It sends no tool confirmations and shows none of the agent's messages, so an async loop of yours runs next to it. The work then divides this way:

| Job | Owner |
|---|---|
| Send the `user.message` | Your loop |
| Display agent messages | Your loop |
| Confirm paused calls, `agent.custom_tool_use` included | Your loop |
| Run allowed custom tools and send results | Runner |

Your loop must also keep reconnecting until the turn is over, since the runner is stopped once that loop returns.

One precondition applies if you pick the runner: install the latest Anthropic Python SDK. An older runner can execute a custom tool call that was denied.